**Finding latency and token counts per model call**

How long did one request to the Claude API take, which model handled it, and how many tokens did it use? For an agent built on the Claude Agent SDK, the OpenTelemetry trace answers all three questions in one place. Every API call gets its own span, with those values stored as attributes. Search your tracing backend for `claude_code.llm_request` to find them, keeping in mind that beta span names and attributes can change between releases.